**Works on my laptop, `authentication_error` in CI. A permissions thing?** *Calling Claude Managed Agents, and ops wants to know whether to grant more access.*

More access isn't the fix for that error. On Managed Agents endpoints (beta), `authentication_error` comes with HTTP 401 and means the API key is invalid or missing. Check that the CI job really sends a valid key, either in the `x-api-key` header or as `Authorization: Bearer <key>`.

A permissions problem looks different. It returns HTTP 403 with `permission_error`, which means the API key doesn't have permission for the operation you attempted. Tell ops that 401 points at the key being absent or bad, and 403 points at what the key is allowed to do.